**Changing the system prompt or tools mid-conversation with thinking on**

Q: I've long built agents that rewrite the system prompt between turns and add or remove tools as the task moves along. I keep the thinking blocks intact. Is that enough on Claude Sonnet 5.5?

A: Keeping the blocks intact isn't enough on that model. With Claude Sonnet 5.5 (`claude-sonnet-5-5`) on the Claude API, each thinking block is also tied to the conversation prefix it was produced from. The prefix is the system prompt, the `tools` array and all earlier messages. If any of those change and you then replay the block, it no longer matches its conversation, even though the block itself is untouched. Appending " Thanks!" to an earlier user message counts as a change. Accounts created on or after August 31, 2026 get a 400 error for this by default, and older accounts can opt in. Leave earlier turns as they were.